# Order of operations for Terraform on Claude Platform on AWS

Getting the Anthropic Terraform provider from an empty directory to a Terraform-created workspace follows a fixed sequence, because each stage supplies something the next one needs.

**Stage 1: the console.** A block with `platform = "aws"` can't omit `workspace_id`, so a workspace must exist first. Create it in the AWS Console, and note its ID and AWS region.

**Stage 2: the credentials.** Two conditions apply together. The AWS credentials must belong to the account you will give as `aws_account_id`, or the provider stops. They must also hold the permissions in the IAM policies for Claude Platform on AWS.

**Stage 3: the first configuration.** Fill in the four required arguments, with the ID and region from stage 1, and declare the new workspace:

```hcl
provider "anthropic" {
  platform       = "aws"
  aws_region     = "us-west-2"
  aws_account_id = "123456789012"
  workspace_id   = "wrkspc_01AbCdEf23GhIj"
}

resource "anthropic_workspace" "staging" {
  name = "staging"
}
```

Applying this creates `staging` in `us-west-2`, since `anthropic_workspace` takes its region from the `aws_region` of the provider block.

**Stage 4: the second configuration.** To use `staging`, write another configuration whose provider block carries the new workspace's ID in `workspace_id`. Its `aws_region` is the region of that workspace, which is again `us-west-2`, and `platform` and `aws_account_id` remain required.